A callback for a user joining or for video starting does not run the instant the event happens in a Windows Zoom app. First a message has to be taken from the thread's queue by `PeekMessage` or `GetMessage` and dispatched by the app's own message loop. If nothing processes the queue, the callback never fires. The Zoom plugin for Claude traces this dependency to how the Zoom Video SDK works: it uses Windows messaging to dispatch callbacks, posting a message to the thread's queue for each event.